# Questions and answers on gaps, formats and registration in scvi-tools data

These answers follow the data preparation reference of the scvi-tools skill in the Bio-Research plugin, which Anthropic publishes in the GitHub repository anthropics/knowledge-work-plugins. The name `adata` stands for the AnnData object being prepared, and `adata.X` for its data matrix.

**Some cells have no cell type annotation. Can scANVI still use the dataset?**
Yes. scANVI, the model set up with cell type labels, takes its annotations from `adata.obs["labels"]`, and that column can include "Unknown" for cells that are unlabeled.

**Are NaN entries handled the same way as missing labels?**
No. NaN in the data is listed as an issue whose cause is missing values, and the remedy is to filter or impute. An "Unknown" label, by contrast, is an allowed entry.

**Sparse counts are said to be OK, so why might a sparse matrix error appear?**
Raw integer counts may indeed be sparse, but the reference also lists sparse matrix errors and attributes them to an incompatible format. Its solution is to convert the matrix:

```python
adata.X = adata.X.toarray()
```

**Where on the object can the registered data be seen?**
Data is registered for a model by `setup_anndata()`. The reference views it by printing two keys of `adata.uns`, namely `_scvi_manager_uuid` and `_scvi_adata_minify_type`:

```python
print(adata.uns['_scvi_manager_uuid'])
print(adata.uns['_scvi_adata_minify_type'])
```